Anthropic's quarterly board deck is difficult to keep consistent, says Alice Fong of the company's corporate finance and strategy team. Its numbers keep being refreshed up to the morning it goes out, and partners update their own slides at the same time. Each update means checking again that commentary on one slide reconciles with figures on another and that nobody has introduced a metric without defining it. Fong says Claude now holds this "integrity layer," leaving her time for the narrative.